**Troubleshooting: 400 errors after switching a request to `claude-opus-5-5`**

*Symptom.* You changed the model ID in a working Messages API request to `claude-opus-5-5`, and the API now returns a 400 error. Three parts of the request are worth checking on Claude Opus 5.5.

*Check the `thinking` field.* Claude Opus 5.5 does not allow thinking to be turned off. Either of these settings is rejected:

```
thinking: {"type": "disabled"}
thinking: {"type": "enabled", ...}
```

Changing `disabled` to `enabled` therefore does not help. Delete the field, and use the effort parameter to set how deeply the model thinks.

*Check `tool_choice`.* If its type is `any` or `tool`, that is a cause. Claude Opus 5.5 shares this restriction with Claude Fable 5.1. Switch the type to `auto` and pair it with strict tool use.

*Check the computer use tool, and note your platform.* The `computer_20251124` tool fails with a 400 for Claude Opus 5.5 on two platforms, the Claude API and Claude Models on Google Cloud (Google managed). Replace it there with the `computer_toolset_20260801` toolset. This explains a confusing case: a computer use setup can run on Amazon Bedrock, where `computer_20251124` still works with Claude Opus 5.5, and fail when it is moved to the Claude API.

*Confirm what the platform offers.* The model itself is available on the Claude API, Claude in Amazon Bedrock, Claude Platform on AWS, Claude Models on Google Cloud (Google managed), and Claude in Microsoft Foundry. Fast mode for Claude Opus 5.5 is a research preview available on the Claude API.